A font foundry's proofing agent has picked up a job for the wrong typeface family, and the developer on duty is about to power off the studio server to end it. The foundry uses Claude Managed Agents (beta) with a self-hosted environment, where StopWork is the operation for halting a work item that has been claimed. The request names both the environment and the item:

```http
POST /v1/environments/{environment_id}/work/{work_id}/stop
x-api-key: <key>
anthropic-version: 2026-10-21
anthropic-beta: managed-agents-2026-04-01
```

Authentication uses `x-api-key`. In the Python and TypeScript SDKs the call is `client.beta.environments.work.stop`, and the beta header is set automatically. StopWork belongs to self-hosted environments and applies to claimed items, so the developer needs the `work_id` of the mistaken job along with the `environment_id`.